Push notifications for a cycling club must be short, so a Go backend on the Claude API's beta types passes Claude a one-line system instruction, built with the same text-block helper it uses for riders' questions. In Go SDK v2 (API version `2026-10-21`), system messages have their own block types and that helper's result no longer fits.

`BetaSystemMessageParam.Content` is a `[]BetaSystemMessageParamContentUnion`, which holds `text`, `tool_addition`, and `tool_removal` blocks. `NewBetaSystemMessage` takes blocks of that same type, so the text block is rewritten:

```go
// v1
anthropic.NewBetaTextBlock("Be brief.")

// v2
anthropic.BetaSystemMessageParamContentUnion{
	OfText: &anthropic.BetaTextBlockParam{Text: "Be brief."},
}
```

Outside beta the type is simpler. `SystemMessageParam.Content` is a `[]TextBlockParam`, a slice of text blocks with no union around them.